**Connector, plugin, and skill: three terms in Claude Desktop for Claude for Government**

A *connector* gives Claude a way to reach another service, with Microsoft 365 as one example. A *plugin* is a package of skills and commands. A *skill* teaches Claude to do one task the way the user wants it done, and it is set up once and then reused. All three terms appear in Claude Desktop when it is connected to Claude for Government, under Plugins in the sidebar.